A data team at a dialysis provider works on a HIPAA-ready Claude Enterprise plan. The analysts run Claude sessions on their own laptops, some in the terminal and some in the desktop app, and their manager asks which models are allowed under the company's agreement with Anthropic.

When the HIPAA configuration is applied to Claude Code (local mode) and Claude Cowork (local mode), members can use Anthropic's Covered Models in both products under the Business Associate Agreement (BAA). Local mode means that the session runs on the member's own computer. Covered Models are a group of models that require 30-day data retention.

One setting can block this. While the organization has zero data retention (ZDR) for Claude Code, Claude Code can't use Covered Models, unless Anthropic has expressly authorized it for that organization. The manager should confirm both the HIPAA configuration and the ZDR status of Claude Code.